**What fallback credit changes on a bill**

When a Claude model refuses a request, a developer can send the same conversation to a different model, called the fallback model. If the refused request was reading a long prompt from its cache, that retry would ordinarily pay to cache the conversation again, this time on the second model. Fallback credit, a Claude Platform beta feature turned on with the beta header `fallback-credit-2026-07-01`, exists to avoid paying for that cache twice. The refusal comes with a credit token, and the retry redeems it.

Using the credit costs nothing. Its whole effect is a change of rate for one group of tokens: those that the refused request read from its cache. On the retry they are charged at the fallback model's cache read price rather than its cache write price. All other parts of the retry are charged at the ordinary model prices. Because cache read prices vary from model to model, the size of the saving depends on which fallback model is chosen.

The response reports the credit as a transfer between two counters in the retry's `usage` object. Some number of tokens leaves `cache_creation_input_tokens`, and the identical number is added to `cache_read_input_tokens`, so the sum of the two fields stays what it would have been.

Those numbers describe billing, and they should not be read as a sign that caching was skipped. The fallback model still writes its cache during the credited retry. A following turn sent to that same model can therefore read the cached conversation, just as it could after an uncredited retry.